Progressive disclosure on the Claude API defers context out of the prompt prefix so the model fetches it on demand, and it carries a caveat. The model may spend discovery turns retrieving what it used to read inline, so a smaller prefix is not automatically a cheaper task. Each change should be validated against an eval. On the workload in Anthropic's cookbook, wrapping the manual in a tool matched the explicit-breakpoint caching configuration on cost and gave back accuracy.